**Replaying one saved conversation from two Claude clients**

Consider a database of Claude responses kept exactly as received, some with a `fallback` block that marks a switch of model after a refusal. A plain SDK client forwards those blocks untouched, so the API requires a `server-side-fallback` beta for its requests. Another client reads the same records, yet its requests contain no `fallback` blocks. That second client has the client-side refusal fallback middleware registered, a beta component that removes the blocks from the history before each request goes out.